How long can a team count on a model staying in service? One answer on Claude Platform is "not sooner than December 21, 2027," which is the earliest point at which retirement can happen for the model that launched on December 21, 2026. That model is Claude Sonnet 5.6. It carries the status Active (latest), and Anthropic's tagline for it is "the best combination of speed and intelligence."